**Shared artifacts in Claude**

An artifact is something Claude builds from a chat, such as a document, a slide deck, a design, an animation, or a dashboard that updates on its own. A user can create an artifact and share it directly from the chat. What a particular user can make and share depends on that user's plan.

Sharing changes how a team handles a document. In the familiar routine, one person downloads a file and shares it, another person edits it, and the file gets sent back. A shared doc in Claude replaces that cycle. The team works on the same doc, and each person's comments and changes appear for the others as they happen.

Presence is part of this shared view. Anyone who has been added to a doc can see who else is active in it, along with the comments and changes that other people make. Suppose two teammates are both in a weekly planning doc. Each can tell that the other is there, and when one of them comments on a deadline, the other sees the comment without waiting for a new copy of the file.

The artifacts tab in Claude serves two purposes. It is the place to start a new artifact from a template, and it is also where a user gets back to existing work. The tab gives access to all the artifacts that the user has made, as well as those that other people have shared with them.